Students can work interactively through past exams and assignments with an AI tutor on hand at any hour, get answers about lecture notes that cite the course materials, and receive help in real time while a classroom discussion section is under way. These benefits apply when an instructor adopts the Claude-powered Pensive platform as the course's official AI Teaching Assistant, according to Anthropic's customer case study on the company.